# Worked example: one Agent SDK hook in Python and in TypeScript

This example ports a small `PreToolUse` hook, a callback that the Claude Agent SDK runs before a tool call, from Python to TypeScript. The hook prints the path of each Write or Edit call and returns an empty object, so normal permissions still decide the call.

In Python (`claude_agent_sdk`), the callback takes `input_data`, `tool_use_id` and `context`. Data is read by key: `"tool_input"` holds the tool's arguments and `"hook_event_name"` holds the event name. Registration uses `HookMatcher` inside `ClaudeAgentOptions`, and the options can go to `ClaudeSDKClient(options=options)`.

```python
from claude_agent_sdk import ClaudeAgentOptions, HookMatcher

async def show_path(input_data, tool_use_id, context):
    print(input_data["hook_event_name"], input_data["tool_input"].get("file_path", ""))
    return {}

options = ClaudeAgentOptions(
    hooks={"PreToolUse": [HookMatcher(matcher="Write|Edit", hooks=[show_path])]}
)
```

In TypeScript (`@anthropic-ai/claude-agent-sdk`), the callback is a `HookCallback` with the parameters `input`, `toolUseID` and `{ signal }`. A plain object with `matcher` and `hooks` takes the place of `HookMatcher`, and it goes into the `options` of `query()`.

```typescript
import { query, HookCallback, PreToolUseHookInput } from "@anthropic-ai/claude-agent-sdk";

const showPath: HookCallback = async (input, toolUseID, { signal }) => {
  const preInput = input as PreToolUseHookInput;
  const toolInput = preInput.tool_input as Record<string, unknown>;
  console.log(preInput.hook_event_name, toolInput?.file_path as string);
  return {};
};

for await (const message of query({
  prompt: "Create a notes.txt file",
  options: { hooks: { PreToolUse: [{ matcher: "Write|Edit", hooks: [showPath] }] } }
})) {
  console.log(message);
}
```

The port adds two casts that Python has no counterpart for. `input as PreToolUseHookInput` selects the specific hook type for type safety. `tool_input` arrives typed as `unknown`, so it needs a cast such as `as Record<string, unknown>` before `file_path` can be read. In both languages the matcher excludes files written through Bash commands.